**Q: So if I've read this correctly, seeing who collaborates on a Zoom doc and adding more people both go to the same URL, only with different HTTP verbs?**

Right. The Zoom Docs API uses the path `/docs/files/{fileId}/collaborators` for both, according to the endpoint reference in the Zoom plugin from Anthropic's knowledge-work-plugins repository. A GET on that path lists the file's collaborators, and the operation is named `ListCollaborators`. A POST on the identical path adds collaborators to the file, under the operation ID `AddCollaborators`.

```
GET  /docs/files/{fileId}/collaborators   ListCollaborators
POST /docs/files/{fileId}/collaborators   AddCollaborators
```

These are two of the four operations under the Collaborator tag.